A nursing student working night shifts has a chemistry problem set due, and she knows that checking her final numbers will not prepare her for the exam. She needs someone to show how each step follows from the last. Solvely.ai's "Study Mode" is meant for this. It is part of the homework support in Solvely's Claude-powered learning companion, which guides students through problem-solving with step-by-step explanations. In Study Mode, the platform walks the student through each step of a solution the way a tutor would. The stated aim, according to Anthropic's case study on Solvely, is genuine understanding rather than just answer-checking, which matches what she needs from her study time.